**onStartSend in the Zoom virtual camera example**

`onStartSend` is where the virtual camera sample in the partner-built Zoom plugin's Linux Video SDK guide (Anthropic's knowledge-work-plugins repository) pushes frames. It loops while the `sending_` flag is true, passes YUV420 planes to the stored sender, and sleeps 33 milliseconds, giving about 30 FPS. `onStopSend` clears the flag, and `onUninitialized` nulls the sender.

```cpp
while (sending_) {
    // Load or generate YUV420 frame
    sender_->sendVideoFrame(yBuffer, uBuffer, vBuffer,
                           width, height, 0, rotation);
    std::this_thread::sleep_for(std::chrono::milliseconds(33));  // ~30 FPS
}
```

```cpp
void onStopSend() override {
    sending_ = false;
}
void onUninitialized() override { sender_ = nullptr; }
```